**Why did Claude Code stop my background command after half an hour?**

Thirty minutes is the default time limit that Claude Code 2.1.285 placed on background Bash and PowerShell commands. From that version on, a command started with `run_in_background` stops once it reaches its limit, which is set by the command's `timeout`. The default is 30 minutes and the maximum is 2 hours, so a longer `timeout` can extend the run but not past two hours. Claude is notified when a background command is stopped this way.